`client.beta.files` and `client.files` split the file work for Claude Managed Agents (beta) in the Python SDK. The first lists a session's files and is given the beta header explicitly; the second performs uploads and downloads.

```python
files = client.beta.files.list(
    scope_id="sesn_abc123",
    betas=["managed-agents-2026-04-01"],
)
content = client.files.download(files.data[0].id)
content.write_to_file("output.txt")
```

Here `sesn_abc123` is the session ID, `files.data[0].id` picks the first listed file, and `output.txt` is the local destination.